**For a year-over-year comparison in `edgartools`, I suspect one 10-K is usually enough and I can skip downloading last year's. Correct?**

For financial statement figures, that is usually correct. The same statement usually carries the prior period's column, and the `edgartools-sec-data` skill in Anthropic's Research Desk workshop says to use that column for year-over-year comparisons instead of fetching another filing. The XBRL statements come from the filing object's `financials`:

```python
tenk = filing.obj()
financials = tenk.financials

income = financials.income_statement()
balance = financials.balance_sheet()
cashflow = financials.cashflow_statement()
```

For the latest annual figures, `company.get_financials()` is an alternative starting point. The three statement methods return tabular objects that are pandas-friendly.